**Tracing one tool call that carries an agent's identity**

Suppose an agent on a self-hosted Claude Managed Agents server calls a tool at `https://mcp-gateway.example.com/tickets`, and the gateway wants to know which agent is asking. Agent identity answers that question in three stages.

First, the server signs a JSON Web Token (JWT) that names the agent and expires soon, and it sends that token with the MCP call. The settings file determines who can be sent such a token:

```yaml
agent_identity:
  issuer: https://agents.example.com
  key_file: /run/cma-server/agent-identity/signing-key.pem
  direct:
    audiences:
      - audience: https://mcp-gateway.example.com
        urls:
          - https://mcp-gateway.example.com
```

An `audience` is the `https://` URL that stands for a single receiver, meaning an MCP server or gateway. The entries in `urls` are URL prefixes, and the tickets endpoint falls under the one shown. The gateway's hostname is also listed in `mcp.allowed_hostnames`.

Second, the gateway needs public keys to check the signature. It fetches them from the issuer URL, here `https://agents.example.com`. That address is a bare `https://` URL, with neither a path nor a trailing slash, on a hostname the operator can keep. Its root serves the exported `issuer-files` directory as `application/json`, a job that a static web host can do. The Managed Agents server is not a candidate, since it does not serve the keys at the paths where receivers look for them.

Third, once the token checks out, the gateway knows the agent's name and can give that agent access of its own, separate from other agents.

The last stage has to be ready before the first one goes live. When an agent starts sending tokens to a gateway that does not yet accept them, its calls can fail.